**Rounding always felt a little like fudging to me. Surely the honest thing is to report every digit the calculation gives, so wouldn't Anthropic's data plugin want Claude to keep them all?**

The plugin's guidance points the other way. Its statistical-analysis skill, found in the anthropics/knowledge-work-plugins repository, tells Claude to round numbers appropriately and notes that "About 5%" is often more honest than "4.73%". The concern is false precision: a statement like "Churn will be 4.73% next quarter" implies more certainty than is warranted. The skill says "often", so the instruction is to round appropriately, and it does not claim that the rounded figure is better in every case.